**Three PaidSync.ai Skills Compared: Planning, Waste and Lead Quality**

Three skills in LinkedIn Ads Skills by PaidSync.ai, a Claude marketplace plugin for LinkedIn Campaign Manager, deal with who a campaign reaches and whether those people are worth the cost. They approach the matter at different points, as the plugin's listing describes them.

| Skill | Main action | What it examines or produces |
|---|---|---|
| `linkedin-campaign-build` | Plans a full campaign from a short brief | Campaign group, objective, targeting, exclusions, audience size |
| `linkedin-wasted-spend` | Finds spend with no return | Campaigns and ads with cost but no leads or conversions; spend outside the ideal buyer |
| `linkedin-lead-gen-forms` | Reviews and builds Lead Gen Forms | Cost per lead against cost per qualified lead, form opens, completion rate, fields, custom questions |

The first two skills share some of their dimensions. When `linkedin-campaign-build` sets up targeting, it works with job title, function, seniority, company and industry. When `linkedin-wasted-spend` examines an existing account, it checks job titles, seniorities and companies to see where money has gone to people who do not match the ideal buyer. One chooses an audience for a new campaign, while the other inspects where spending has already landed.

The third skill concentrates on the form itself. Its stated aim is lead quality and not volume alone, which is why `linkedin-lead-gen-forms` compares the cost of every lead with the cost of a qualified lead, taking the qualified figure from the advertiser's CRM (customer relationship management system). It can also build forms as well as review them.